# Administrator runbook: import wizard errors in Claude Desktop on 3P

A user of Claude Desktop on third-party (3P) chooses an export zip file on a new device, and the import wizard rejects it. Match the message to its entry.

**Couldn’t read that file. Choose a different zip.** On Windows, ask whether the user chose the file from a network path such as `\\server\share`. If so, they copy it to a local folder on the new device, or choose it from a mapped network drive such as `Z:\`. In any other case, they copy the file from the old device again, or export again.

**That export was made in another organization. Choose an export made in this organization.** Check that both devices are in the same organization.

**Couldn’t unpack this export**, code `UNPACK_FOLDER_BLOCKED`. The app unzips the chosen file into the `import-bundles` folder of the user's application-data directory. This message means that it can't use that folder, for example because the user's account can't open it. The user first waits a moment and chooses the file again. If the message returns, work on the user's device:

1. Have the user quit Claude Desktop. Closing the window can leave the app running.
2. Delete `import-bundles`, whether it's a folder, a file, or a link. For a link, delete only the link, not what it points to.
3. Have the user open Claude Desktop and import the same export file. The app creates the folder again.

Step 2 doesn't touch the export files, which stay where the user saved them. The folder holds only unzipped copies.

If the error still appears, send the code and a diagnostic report to your Anthropic representative.